**Q: I've set up logins for plenty of SaaS tools but never Claude. Which identity topics should I read up on for our organization?**

Four topics cover identity and access when you set up Claude for an organization, and the Help Center has an article on each:

- "Set up single sign-on (SSO)"
- "Set up provisioning"
- "Roles and permissions"
- "Manage members and seats"

A fifth Help Center article is titled "Before you turn on single sign-on (SSO) or provisioning." As its title indicates, it is meant to be read ahead of enabling either one. All five are linked from the Reference list on Claude Academy's "Set up and govern Claude" page.